A mixed configuration in the Claude Messages API's beta MCP connector is an allowlist whose entries also carry their own settings. This `mcp_toolset` configures a Model Context Protocol (MCP) calendar server:

```json
{
  "type": "mcp_toolset",
  "mcp_server_name": "google-calendar-mcp",
  "default_config": {
    "enabled": false,
    "defer_loading": true
  },
  "configs": {
    "search_events": {
      "enabled": true,
      "defer_loading": false
    },
    "list_events": {
      "enabled": true
    }
  }
}
```

`search_events` is enabled and uses `defer_loading: false`. `list_events` is enabled too, but it sets no `defer_loading` value, so it inherits `true` from `default_config`, and its description is not sent to the model initially. All remaining tools are disabled.